The Rust SDK for the Claude API is a software development kit for building with Claude in the Rust programming language. It works with typed requests and responses. Anthropic announced in its Claude changelog that the SDK is available in public beta, so its release status is beta rather than general availability.